The Experimental stage of the Model Context Protocol (MCP) extension lifecycle has two entry routes under SEP-3392 (Final, created 2026-09-25). An Extension Maintainer, meaning a maintainer listed in the repository's `MAINTAINERS.md`, can add the extension to an `ext-<area>` repository at `specification/experimental/<name>`. Alternatively, any Maintainer can create an `experimental-ext-` repository for it. These are the rules as accepted, and the current MCP specification and changelog cover later changes.